`--help` output is the primary way an agent learns the interface of a script bundled in an Agent Skill. It should contain a brief description, the available flags and usage examples. It should also be concise, since the text enters the agent's context window alongside everything else the agent is working with.

```
Usage: scripts/process.py [OPTIONS] INPUT_FILE

Process input data and produce a summary report.

Options:
  --format FORMAT    Output format: json, csv, table (default: json)
  --output FILE      Write output to FILE instead of stdout
  --verbose          Print progress to stderr

Examples:
  scripts/process.py data.csv
  scripts/process.py --format csv --output report.csv data.csv
```